**Test setup button (EFS customer-owned storage)**

**Test setup** starts Anthropic's check of an Amazon S3 bucket that you're connecting for Enterprise Frontier Safeguards, a beta offering. Clicking it in the Claude Console's **Connect storage** dialog makes Anthropic examine the bucket, the bucket's key, and the roles for Sealed Safety Data, then list anything that needs fixing. A passing result lets you select the bucket for each workspace that should use it. The test doesn't read any role's permissions or trust policy, so if you built the IAM roles with your own tooling, compare them with the CloudFormation template yourself.